Priya freelances on a Max plan and wants a thorough bug hunt on each client branch before merging. She assumes her subscription covers as many deep checks as she likes.

Ultrareview, the multi-agent cloud review that Claude Code runs with `/code-review ultra`, fits the job but is paid for differently. It is a premium feature billed against usage credits, not against a plan's included usage. Pro, Max, and Ultra accounts each receive 3 free runs, granted once and never refreshed, so Priya's fourth review draws on usage credits. If she later joins a company on a Team or Enterprise plan, no free runs apply and every review is billed to the organization. Ultrareview is a research preview, so its pricing and availability may change. For quick feedback that counts toward normal usage, she can run the local `/code-review`.